The Compliance API became self-serve and generally available, according to an entry in Anthropic's Claude changelog titled "Compliance API is now self-serve." Admins of eligible standalone Claude API organizations and eligible Claude Platform on AWS organizations can switch it on themselves in Claude Console. No request to the organization's Anthropic account team is needed. The self-serve option is limited to organizations that are eligible and to users who hold the admin role.